**Reviews arriving in Portuguese, Korean and Polish**

A mobile game studio launches worldwide, and player feedback starts arriving in many languages. The developer who built an English feedback summarizer on Claude assumes that he now needs a different vendor for each market.

Multilingual support is part of Claude Platform: Claude works in many languages, and its performance in them is strong relative to English. English is the reference point for that comparison.

The studio can therefore send the feedback to Claude in the language in which players wrote it, using the same integration that handles English reviews. Working in many languages is an ability of Claude itself rather than a second service attached to it. The developer can try a sample of real reviews from each market to see how the summaries read before dropping the multi-vendor plan.